Half of a CTO's staff live in the terminal and the other half refuse to leave their editor. Procurement is pressing her to choose one AI coding tool for everybody, and she suspects that either choice will frustrate someone.

Stripe declined to pick a single winner, according to Anthropic's Claude Code case study. Its developer infrastructure team enabled six different coding assistants, reasoning that different kinds of engineers prefer different ways of interacting. Infrastructure engineers prefer command-line tools, while product engineers want in-editor experiences, so forcing everyone into one tool would leave productivity on the table. Scott MacVicar, who runs the group, said at the time: "We're really just going broad and haven't started doing any consolidation." The case study notes that breadth brought its own problem, since every tool still had to meet enterprise security requirements.